**What the AWS Amplify plugin covers for Amplify Gen 3**

The AWS Amplify plugin on the Claude marketplace deploys and hosts sites and apps on AWS with AWS Amplify Gen 3. According to its listing, the Gen 3 coverage includes:

- environments
- Git and pull request deploys
- custom domains
- logs
- a managed Postgres backend with sign-in and row level security

The last item names three things together: the managed Postgres backend, its sign-in, and its row level security.